**My Claude app pulls invoice totals into JSON and also writes a one-paragraph note about each invoice. Do I need to pay for a model to grade all that?**

Only for part of it. The extracted data has a constrained output space, so plain code can grade it: validate the JSON against its schema and exact-match the total. Programmatic checks like these are free and deterministic. The family also covers substring containment, a label from a fixed set, code that compiles and a test that passes.

The condition is that the check measures the answer and not the phrasing. Your note is free-form prose with many valid wordings, so a programmatic check there would be brittle. Grade the note with a model judge instead.